One Python codebase can run against different AWS regions and Claude workspaces without code edits, by letting each deployment's environment define `AWS_REGION` and `ANTHROPIC_AWS_WORKSPACE_ID`. The Claude Platform on AWS client reads both. An environment with no workspace ID produces an error, and so does one where a region is needed and none can be found. The client that behaves this way, currently in beta, is created empty:

```python
from anthropic import AnthropicAWS

client = AnthropicAWS()
```